When effort stays at `high` or lower, two models will answer a Messages API request with thinking fully removed through the same parameter value: Claude Opus 5 and Claude Haiku 5.5. Their IDs are `claude-opus-5` and `claude-haiku-5-5`. At an effort level above `high`, neither model turns thinking off. The value that they both accept for `thinking.type` is `"disabled"`, shown here in Python SDK form for Haiku 5.5:

```python
model="claude-haiku-5-5",
thinking={"type": "disabled"},
```